Assessing whether two marks might be confused involves comparing them by sight, sound, meaning and commercial impression, and comparing the goods or services by expected source, since they need not be identical. The remaining factors are likelihood of expansion (also called bridge-the-gap), actual confusion, intent, the senior mark's strength, consumer sophistication and channels of trade. Claude flags how each one cuts when running the trademark mode of `infringement-triage`, a skill from Anthropic's claude-for-legal ip-legal plugin.